The managed settings that connect the Claude Code command-line tool to Claude for Government (where Claude Code is in early access) should be tested on a single device before the wider rollout. An administrator account places them at the location for the operating system, for example `/Library/Application Support/ClaudeCode/managed-settings.json` on macOS, `C:\Program Files\ClaudeCode\managed-settings.json` on Windows, or `/etc/claude-code/managed-settings.json` on Linux. The confirmation checks that follow are run as an ordinary user. They cover the sign-in screen, the `env` block, the setting sources, and the organization's settings.